Every regional business in a garden centre group gets its own weekly login summary, produced with a key limited to that business. The developer tries to add a comparison with the previous autumn and finds no logins before December 2026.

The summaries rely on copies. The Activity Feed of Claude's Compliance API records sign-ins, sign-outs and some setting changes a single time, for the parent organization. It then adds a copy for each linked organization that the activity applies to, and a key restricted to one organization reads that organization's copies. Copies are not backfilled, and activities dated before December 2026 have none. The regional summaries can therefore start no earlier than that month. For the older period, the developer can request the original activities with a parent organization key, leaving out the `organization_ids[]` filter.